# From Analysis to Delivered Report in the earnings-analysis Skill

Anthropic's financial-services GitHub repository contains an agent plugin called earnings-reviewer, and its earnings-analysis skill turns a covered company's quarterly results into an equity research earnings update through a five-phase workflow. Three of those phases show how analysis becomes a checked document.

Analysis is Phase 2, budgeted at 2-3 hours. It consists of beat/miss analysis for each key metric (whether results beat or missed estimates), a breakdown by segment, geography and product, a study of margins and guidance, and an update of the financial model and estimates. The detailed framework is in `references/workflow.md`, the file that gives step-by-step procedures for Phases 1-5, including data collection, analysis, chart generation and report creation.

Report Creation is Phase 4, also 2-3 hours, and yields an 8-12 page DOCX report with a specific structure. The first page is an earnings summary carrying the rating, price target and key takeaways. Detailed results analysis occupies pages 2-3, followed by key metrics and guidance on pages 4-5. The updated investment thesis takes pages 6-7, valuation and estimates take pages 8-10, and an optional appendix fills pages 11-12. Page-by-page templates, table formats and formatting requirements come from `references/report-structure.md`.

Quality Check & Delivery is Phase 5 and lasts 30 minutes. Before delivery, the report's content, formatting, accuracy and timeliness are verified. The supporting file is `references/best-practices.md`, which holds a quality checklist, common mistakes to avoid, tips for success and examples of good and bad headlines.